**Q: I'm new to Workers and a bit lost. How is the MCP server code organized, and where do my tools get registered?**

The pattern in the `build-mcp-server` skill of Anthropic's mcp-server-dev plugin has three parts. You define a class such as `MyMCP` that extends `McpAgent`, Cloudflare's wrapper for MCP servers, imported from `agents/mcp`. Its `server` property is set to a new `McpServer`, imported from `@modelcontextprotocol/sdk/server/mcp.js`. Tools are then registered with `this.server.registerTool()` inside `async init()`. In outline, `src/index.ts` looks like this:

```typescript
import { McpServer } from "@modelcontextprotocol/sdk/server/mcp.js";
import { McpAgent } from "agents/mcp";

export class MyMCP extends McpAgent {
  server = new McpServer(
    { name: "my-service", version: "0.1.0" },
    { instructions: "Prefer search_items before get_item — IDs aren't guessable." },
  );

  async init() {
    // this.server.registerTool(...) calls go here
  }
}
```